The settings file template in `create-settings-command.md`, an example command from Anthropic's plugin-dev toolkit for Claude Code, has YAML frontmatter (the block between `---` lines) with four fields, followed by a markdown body:

```markdown
---
enabled: <true if Yes, false if No>
validation_mode: <strict, standard, or lenient>
max_file_size: 1000000
notify_on_errors: true
---

# Plugin Configuration

Your plugin is configured with <mode> validation mode.

To modify settings, edit this file and restart Claude Code.
```

The user's answers fill in `enabled` and `validation_mode`. The body describes the configuration and explains that changing settings means editing the file and restarting Claude Code.